**I wanted to assert on the user profile ID in the Claude response during integration tests. Which field holds it?**

None does. Claude API responses don't repeat the user profile ID, the `uprof_` value sent in the `anthropic-user-profile-id` header to attribute a request to an end customer. A successful call therefore tells you nothing about attribution: a proxy or gateway may have dropped the header, or a code path you missed may never have set it.

You can log the ID with each request and count the end-customer requests that left without one. That measures what you sent, not what arrived. For Anthropic's side, ask your account team what share of your end-customer requests carry a user profile ID.